Two colleagues set up the same legal assistant. Hana enjoys writing her own automations, while Bill wants something that runs on day one without edits. The Legal Builder Hub plugin's cold-start interview separates them with its fifth profile question, tooling comfort, which has three levels. A builder writes their own skills, a tinkerer edits what's installed, and a just-make-it-work user wants it to work out of the box.

The answer feeds `/legal-builder-hub:related-skills-surfacer` and changes what each person is offered. Hana, as a builder, gets the raw registries of community skills and the `/legal-builder-hub:skills-qa` framework, which evaluates a skill against the Legal Skill Design Framework. Bill, as a just-make-it-work user, gets a curated, working pack. A third colleague who adjusts installed skills without writing new ones would answer tinkerer.